The Claude Console has just rejected the bucket that a glassworks' engineer picked for an internal kiln-schedule assistant. A spare bucket is handy, and trying it feels like the obvious next move.

Stop there. With Enterprise Frontier Safeguards (EFS, in beta) on Claude Platform on AWS, a refused bucket means contacting your Anthropic account team before you connect another one.

Bucket choices are also hard to walk back. Once a workspace uses a bucket, that bucket is tied to the organization and its storage destination can't be deleted; treat the tie as permanent. A bucket saved under **Safety Case and Transcript storage**, the setting for the Transcripts and Safety Cases your team reads, can't be cleared while the workspace is on EFS. A later move to a different bucket also starts with asking the account team.